In a chat window, one side types a question and the other side shows the AI's answer. The Anthropic API models a conversation with Claude the same way and separates the turns by who produced them. Text that a human wrote and wants to send to Claude is a user message. Text that Claude generated in response is an assistant message. Together these two types make up the conversation history that the API calls messages.